Reviewing a forecast's search step, a healthcare investor sees that the registry reported more matching trials than were listed, and that only one page was fetched. He suspects something was cut short.

That behaviour follows the rules of Anthropic's Clinical Trial Forecast skill. Each query has a ready-made api_url, fetched with web_fetch. It asks only for NCT ids (fields=NCTId), at most as many as the group keeps (pageSize), and the total (countTotal=true). The answer is JSON, and the values are found at:

```
studies[].protocolSection.identificationModule.nctId
totalCount
```

One page is enough because the run keeps at most pageSize ids per group. The skill therefore says not to follow nextPageToken. The larger figure the investor noticed is the registry's total, which the request asks for alongside the ids.